**Displaying how long a background shell command ran**

An app on the TypeScript Agent SDK, v0.3.334 or later, can display the running time of a background shell command once the task ends. Not every command has a time: one that Claude Code couldn't time, for instance because it failed to start, comes without the value, so the display needs a fallback. Read the number from outside the `usage` object, in the `duration_ms` field of `SDKTaskNotificationMessage`.

```typescript
function label(message: SDKTaskNotificationMessage) {
  return message.duration_ms === undefined
    ? "time unavailable"
    : `${message.duration_ms} ms`;
}
```